**Q: I thought Claude Mythos always got documented alongside Claude Fable. Which of the joint documents should I open for Claude Mythos Preview?**

Open its own document instead. Claude Mythos Preview has a standalone system card, the detailed documentation for that model, at https://www.anthropic.com/claude-mythos-preview-system-card. The pairing you have in mind holds for the numbered versions: Claude Mythos 5, 5.1 and 5.2 each share a card with the Claude Fable model of the matching version. The Preview model is listed apart from those three, under the title "Claude Mythos Preview System Card", and that entry names no Fable model.